`hostname`, run by the agent through the bash tool, serves as the sandbox check for self-hosted Claude Managed Agents on Docker Compose. Send the session this message:

```text
Run `hostname` with the bash tool and tell me the output.
```

The agent answers with a name that begins with `cma-sandbox-`. That value names the sandbox container in which the command executed, which confirms that the tool call ran in a sandbox and not on your machine.